**Excluding Anthropic's key-check noise from CloudTrail**

*Need to drop Anthropic's expected access-denied events from our CloudTrail view. Which fields?*

Use three fields, and require all of them to match. On Claude Platform and Claude Enterprise, each check Anthropic runs on a customer-managed encryption key (CMEK) adds four expected access-denied errors to CloudTrail, and these values identify them:

* `requestParameters.encryptionContext.associatedData`: `Y21lay12YWxpZGF0aW9u`
* `userIdentity.accountId`: `915198916910`
* `resources.ARN`: `arn:aws:kms:<REGION>:<AWS_ACCOUNT_ID>:key/<KEY_ID>`

Replace the placeholders in the ARN with your key's region, AWS account ID, and key ID. Filter out an event only when all three values are present, because any caller can set the `associatedData` value and it isn't sufficient alone.